Lucas, a student on a claude.ai Pro plan, added his five-hour usage to the bar at the bottom of Claude Code. Each new session begins with the word "null" sitting there, and he has been stripping it out with `sed`.

His status line script receives JSON on stdin, and `rate_limits` isn't in it until the session's first API response. jq's `// empty` fallback handles a possibly absent field more cleanly, since it outputs nothing when the value is missing:

```bash
five=$(jq -r '.rate_limits.five_hour.used_percentage // empty')
if [ -n "$five" ]; then echo "5h: ${five}%"; fi
```

The fallback also covers later gaps, because Claude Code drops the `five_hour` window once its `resets_at` time passes. `rate_limits` is sent only to claude.ai Pro, Max and Ultra subscribers, or behind a Claude apps gateway that sets a spend limit.